**`agent.custom_tool_use` marked `"ask"` needs two replies when approved**

`agent.custom_tool_use` is the Claude Managed Agents event (beta `managed-agents-2026-04-01`) for a call to a custom tool, which is a tool the client runs itself. If the event shows `"evaluated_permission": "ask"` and the client approves, two replies follow. The first permits the call:

```json
{ "type": "user.tool_confirmation", "tool_use_id": "sevt_abc123", "result": "allow" }
```

The second is sent after the client has run the tool:

```json
{
  "type": "user.custom_tool_result",
  "custom_tool_use_id": "sevt_abc123",
  "content": [{ "type": "text", "text": "No linting errors found." }]
}
```

Sending `allow` does not cause the custom tool to run.